Priya runs the backend for a customer support assistant built on the Claude API. Her team relies on prompt caching, yet some follow-up requests in a conversation keep missing the cache, and nobody can say which part of the prompt moved. They have been guessing.

Anthropic announced a feature for this on May 13, 2026: cache diagnostics, released in public beta for the Claude API. When a request misses the prompt cache, cache diagnostics reports where that prompt diverged from the previous turn. Priya can ask the API why the miss happened and read the answer. She turns it on by passing `diagnostics.previous_message_id` on a Messages request and sending the `cache-diagnosis-2026-04-07` header, which the public beta calls for.